Your product calls a Claude model on Amazon Bedrock every day, yet the allowed-modes check that you run while setting up zero data retention (ZDR) can't find it. Don't drop the model from your ZDR plans on that basis. The check runs on `bedrock-mantle` alone, and Amazon Bedrock may offer the model solely through an endpoint that lacks the check. Whether ZDR works for it stays open until you send a test request under the mode `none`. The endpoint without the check is `bedrock-runtime`.